A seasonal campaign has ended at the marketing agency where Hana looks after developer tooling. She wants to mark the campaign's Claude API key as no longer active, and she is guessing at words such as "disabled" or "off".

Neither word is among the allowed values. A key's status is changed through Update API Key, a beta endpoint of the Claude API, by sending the `status` body parameter to `POST /v1/organizations/api_keys/{api_key_id}`. The allowed values are `"active"`, `"archived"` and `"inactive"`. Hana picks `"inactive"`:

```bash
curl https://api.anthropic.com/v1/organizations/api_keys/$API_KEY_ID \
    -H 'Content-Type: application/json' \
    -H 'anthropic-version: 2026-10-21' \
    -H "Authorization: Bearer $ANTHROPIC_API_KEY" \
    -d '{"status": "inactive"}'
```

Here `$API_KEY_ID` is the ID of the campaign's key. The response is the key object, which includes a `status` field.